After the last grading round on a data-cleaning job, Yusuf notices that the agent takes one more turn. His script reads that turn as a new revision and waits for a score that never comes.

His session uses Claude Managed Agents on Amazon Bedrock (beta header `managed-agents-2026-04-01`), and the `span.outcome_evaluation_end` event that closed the cycle had `result` set to `max_iterations_reached`. This verdict means the evaluation budget was exhausted while criteria were still unmet. One final acknowledgment turn follows, and then the session goes idle. No further evaluation runs.

Yusuf's script should treat `max_iterations_reached` as terminal: expect the single acknowledgment turn, stop waiting for another verdict, and flag the output as not meeting its criteria. Only `needs_revision` leads to another evaluation cycle.